**The call that sends a transcription request**

*I've built the list with my image and my prompt. What's the actual call to send it to Claude, and what values does the cookbook pass?*

Every example in the Claude Cookbook recipe "How to transcribe documents with Claude" makes the same `client.messages.create` call in the Anthropic Python SDK:

```python
from anthropic import Anthropic

client = Anthropic()
MODEL_NAME = "claude-opus-5-5"
response = client.messages.create(model=MODEL_NAME, max_tokens=2048, messages=message_list)
```

Three arguments are passed. `model` is `"claude-opus-5-5"`, `max_tokens` is 2048, and `messages` is `message_list`, your list holding a user message with an image block and a text block. That one call serves typed text, handwriting, forms, document questions and JSON conversion. Only the image and instruction inside `message_list` change.